The `thinking-binding-controls-2026-08-01` beta header makes silent drops visible. When a conversation switches from Claude Fable 5.2 to a model that can't read its thinking blocks, the API removes them and the request still succeeds. With this header sent, `input_transformations` lists each removed block along with `reason: "model_binding_mismatch"`, showing that the change of model caused the drop.